**Checking whether a tunnel certificate is trusted, and when it expires**

To tell whether a tunnel's CA certificate remains in the trusted set, look at its archive time: a null value means it is still there. Its expiry time is `null` for a certificate that does not expire, and a third value reports the moment of registration. In the Anthropic Terraform provider these are `archived_at`, `expires_at` and `created_at`, read-only RFC 3339 datetime strings on `anthropic_beta_tunnel_certificate`.